Ben, who handles marketing for a landscaping company, asked Claude for a color-coded Excel dashboard. What he sees in the chat looks like a plain table, and he is about to complain that the colors and formulas are missing.

He should download the file and open it first. The chat preview of an Excel file that Claude creates shows only the basic table structure. The actual spreadsheet contains working formulas, formatting, color-coded cells and typography, and these may not appear in the chat at all. Once Ben views the full sheet with its formatting intact, he may find that the features he wanted are already there. Any changes he then requests from Claude will be based on the real file.